A platform lead at a publishing house is sorting her team's automation into what can be left alone and what needs rework. One job retires MCP tunnel certificates by calling `POST /v1/organizations/tunnels/{tunnel_id}/certificates/{certificate_id}/archive`, and it has never failed, so she is tempted to skip it.

That job belongs on the rework list. It calls Archive Tunnel Certificate, a beta endpoint of the Claude Admin API that is deprecated. `/v1/tunnels` on the Claude API supersedes it, and the Admin API endpoint will be removed after a migration window. Existing integrations keep working during the window, which is why the job still succeeds.

The replacement, `/v1/tunnels`, uses the `anthropic-beta: mcp-tunnels-2026-06-22` header and a WIF token carrying the `workspace:manage_tunnels` scope, so her plan has to cover the header and the credentials as well as the path.